# Comparison: Shipped and Wanted Connectors in Three Claude for Legal Plugins

In Anthropic's Claude for Legal repository (anthropics/claude-for-legal), CONNECTORS.md separates the MCP (Model Context Protocol) connectors that ship in a plugin's default `.mcp.json` from those the maintainers still want. The commercial, corporate and litigation plugins show how the two lists differ.

**What they share.** TopCounsel ships with all three: commercial-legal, corporate-legal and litigation-legal. Definely and iManage ship with commercial-legal and corporate-legal but not with litigation-legal. Solve Intelligence pairs corporate-legal with a different plugin, ip-legal.

**What each has alone.** Ironclad and DocuSign / DocuSign CLM are defaults only in commercial-legal. Box is a default only in corporate-legal. Everlaw, Trellis and Aurora are defaults only in litigation-legal. Other plugins have exclusive connectors too: Lawve AI goes with legal-builder-hub, and Linear, Atlassian (Jira) and Asana go with product-legal.

**What each still lacks.** For diligence, `corporate-legal` wants VDR (virtual data room) access through SS&C Intralinks or Datasite. For eDiscovery workflow, `litigation-legal` wants Relativity or Everlaw beyond read access, which places Everlaw on both lists: it ships as a default, and more than read access is still wanted. Thomson Reuters (CoCounsel, Practical Law, Westlaw) is wanted for research and drafting in every plugin, so that entry applies to all three.

Two further wanted entries name none of these three plugins. State bar CLE trackers are meant for `law-student` bar prep. Court e-filing systems (PACER write, state e-filing) are tied to no named plugin and would need a hard irreversibility gate.